A founder who repeats the same expert procedure, such as auditing a commercial lease or triaging a patient intake form, may want Claude to carry it out consistently on each run. Capturing such procedures, along with other domain knowledge, builds over months into what Anthropic's Founder's Playbook calls a proprietary knowledge substrate, which it claims a generalist AI cannot match. The feature it names for turning recurring workflows into reusable routines is Skills.